**`/.well-known/mcp-webhook-receiver.json`**

`/.well-known/mcp-webhook-receiver.json` is a document served from a callback URL's `https` origin that declares which path prefixes accept MCP webhook deliveries, as defined in the Model Context Protocol Events extension (SEP-3415, created 2026-10-05, Final).

```json
{"receivers": ["/hooks/"]}
```

A callback URL covered by the document counts as verified, so no challenge POST is needed. It typically fits a gateway or integration platform that fronts many subscriptions. Receivers unable to publish on their delivery origin rely on the verification handshake, a server allowlist or out-of-band verification instead.